**Questions and Answers on Claude's Legal Plugins**

*What is a plugin?*
In Anthropic's guide to Claude for the legal industry, a plugin is a single installable package of skills, subagents and connectors for one practice area. It is one of three building blocks for customizing Claude. The other two are connectors, which provide access to the firm's matter data, and skills, which teach Claude to carry out specific legal tasks repeatably.

*When did Anthropic begin offering legal plugins?*
Its initial legal plugin launched in early 2026.

*Why is there now more than one?*
Lawyers differ in expertise and focus. Anthropic says its later plugins for legal professionals expand beyond the initial one and are aligned to more specific practice areas.

*Can a firm change a plugin?*
It can change the ones Anthropic builds, because they are open source. A firm may install such a plugin as shipped, or fork it in order to substitute its own playbooks and add approval workflows.

*What do partner plugins offer?*
They bring specialized data and provider-built skills into Claude.

*Why would a plugin include subagents?*
Subagents are narrowly scoped helper agents to which Claude can delegate in the middle of a task. Packaging them alongside skills and connectors means a practice area ships with the right helpers built in. Anthropic gives two benefits of subagents. They stop a long matter from overloading one context window, and they allow a firm to place tighter tool restrictions on those parts of a workflow that touch sensitive systems.